**Checklist for reviewers: three places the skill forbids a silent guess**

A lawyer reading a memo from the vendor-agreement-review skill, in Anthropic's commercial-legal plugin (repository anthropics/claude-for-legal), can check it against three rules. Each covers a point where information is missing and Claude is instructed to ask about or disclose the gap.

☐ **Was the price known before routing?** The skill regards it as typical for a master services agreement (MSA) to contain the terms while the price appears on the Order Form. If the main agreement names no dollar figure, Claude is to stop and ask for the annual contract value (ACV), holding off on escalation math and dollar thresholds until then. Quietly assuming a number and routing on it is prohibited, since the guess would flow into the approval call.

☐ **Is a linked DPA labeled as unread rather than missing?** A data processing agreement (DPA) pulled in through language like "as set forth at [URL]" or "available at [URL]" counts as part of the contract, even when nobody has opened it. It should be noted in the Orient table, the summary produced in Step 1, and again in the memo. The skill treats an absent DPA and an unread one as distinct gaps that need distinct labels, and tells Claude not to proceed as if the referenced document were absent.

☐ **Does every severity trace to the playbook?** Severity is always judged against the team's positions in `~/.claude/plugins/config/claude-for-legal/commercial-legal/CLAUDE.md`. When a contract term has no clean match there, the instruction is to ask the user which severity bucket fits and to offer to record that answer in the same file.